After a museum audio-guide team allowed a partner studio's Claude key to work in its agent's sandbox, a developer assumed the agent's spending budget and approval prompts would cover the calls made with it.

They don't. In Claude Managed Agents (beta), a trusted organization is another organization whose API keys and access tokens have been allowed to work in your sandboxes. When sandbox code calls the Claude API with those credentials, the agent's tool settings, approvals and budget don't apply.

The settings for data handling also come from the other side. Such calls follow the trusted organization's data retention, encryption and region settings, in this case the studio's.

Moving the call out of the `limited` sandbox is the alternative. For a result the agent needs during the session, that means a narrow custom tool that the team's application runs and whose input it checks.